**I've built tool loops before and I cap the number of turns. Do memory reads and writes eat into that cap?**

They do in the Claude Cookbook tutorial "Memory & context management with Claude Sonnet 4.6" (May 22, 2025). Its second session calls the Python helper `run_conversation_loop` with `max_turns=5`, and the first three turns contain only calls to Claude's memory tool:

1. Turn 1: `view /memories`
2. Turn 2: `view /memories/review.md`
3. Turn 3: `str_replace /memories/review.md`
4. Turn 4: the code review, followed by another `str_replace` on the same file
5. Turn 5: the corrected code

Claude's first review text therefore arrives on turn 4, and the fix uses the fifth and last turn. Count memory operations when you choose your cap.